**One level of delegation in Anthropic's legal managed agents**

One delegation level is the limit for multi-agent delegation as the anthropics/claude-for-legal repository describes it: workers can be called by an orchestrator, and no worker can call subagents of its own. The repository labels the capability a research preview. In the resolved config, a worker appears as `[{type: agent, id: <created-id>, version: latest}]`, which the deploy script produces from this manifest line:

```
callable_agents: [{manifest: ./subagents/x.yaml}]
```

The field that carries this delegation is `callable_agents`.